Claude API billing is based on actual monthly usage, and all payments are made in USD. Both credit card and invoicing options are available: standard accounts can pay with major credit cards, and enterprise customers can arrange invoicing. The Claude Console, at platform.claude.com, provides usage tracking for developers who want to follow what they have consumed.